**Why identical files can carry different classifications**

Two uploads of the same Plugin files, made at different times in a Claude Enterprise organization, may be labeled differently by the Plugins API. An earlier version might show `null`, might show `contained` although a fresh upload would be `privileged`, `remote` or `null`, or might show `privileged` although a fresh upload would be `contained` or `remote`. The cause is that `reach` is normally computed at storage time under the rules then current. Claude Console organizations and those with HIPAA readiness enabled do not have this API.